**Asking Claude about a document held by an MCP server**

To have Claude summarize a file that a Model Context Protocol (MCP) server exposes as a resource, read it by URI with `read_resource` on the MCP session (`mcp_client`), then place it in a user message together with the instruction text. The Anthropic Python SDK helper that makes the resource fit the `content` list is `mcp_resource_to_content`. It comes with `pip install anthropic[mcp]` on Python 3.10+, and `client` below is async.

```python
from anthropic.lib.tools.mcp import mcp_resource_to_content

resource = await mcp_client.read_resource(uri="file:///path/to/doc.txt")
content = [
    mcp_resource_to_content(resource),
    {"type": "text", "text": "Summarize this document"},
]

response = await client.beta.messages.create(
    model="claude-sonnet-5-6",
    max_tokens=1024,
    messages=[{"role": "user", "content": content}],
)
```